**Q: I assumed auto mode in Claude Code ran every shell command past its classifier, but a colleague says only some commands go through it. Who's right, and can I make it check all of them?**

Your colleague is describing the narrower behavior, in which only arbitrary-code-execution patterns go to the auto-mode classifier. Claude Code 2.1.193 (June 25, 2026) added the `autoMode.classifyAllShell` setting, which routes all Bash and PowerShell commands through the classifier instead of only those patterns. That setting gives you the coverage you expected.

The same release also made refusals easier to understand. It began showing the reason for an auto-mode denial in three places: the transcript, the denial toast, and the list of recent denials in `/permissions`.